Group HD for Zoom Meetings (the meetings product, as distinct from the SDK) depends on how the meeting is being viewed. The HD video resolution guide in the Zoom plugin for Claude marks full-screen mode as required and active speaker mode as required, for 720p and 1080p alike. It also lists mobile support as absent at both resolutions.